**`permissions` in a team's Claude Code `.claude/settings.json`**

The `permissions` object holds three rule lists. In the example below, `allow` runs npm scripts without asking, `ask` confirms before git push commands, and `deny` blocks reads of env files and the secrets folder. The `Read` deny rules cover Claude Code's file tools and the file commands it recognizes, such as `cat`. Some Bash commands can still read a covered file, for example `grep -r` run from the directory that contains it. Allow rules take effect only after each person trusts the folder itself, while ask and deny rules apply in every session.

```json
{
  "permissions": {
    "allow": ["Bash(npm run *)"],
    "ask": ["Bash(git push *)"],
    "deny": ["Read(./.env)", "Read(./.env.*)", "Read(./secrets/**)"]
  }
}
```